Tomasz designs the front end of a geography quiz and wants a flag beside each country that Claude names. He has been searching the lookup response for picture bytes to decode and has found none. His backend follows the April 3, 2024 Claude Cookbook recipe that gives Claude the Wolfram Alpha LLM API as a tool (Python SDK, `claude-haiku-5-5`).

In the recipe's example output, visuals were not embedded as image data. Flags, locations and Wikipedia page hits history each arrived within the text result as a line beginning with "image:" and holding a URL:

```
Flags:
image: https://www6b3.wolframalpha.com/Calculate/MSP/MSP2444241bhh00e1he97fd0000383004g53722f9bd?MSPStoreType=image/png&s=14
```

The example had a single such line under "Flags:" for all five countries. Tomasz should therefore scan the string returned by the recipe's `wolfram_alpha_query` function, which calls the API, and collect the address from each "image:" line.